Midway through setting up her first agent, a founder who runs a meal-planning service is about to paste her secret credential straight into the chat window because it seems fastest.

The launch-your-agent skill, which helps founders build on Claude Managed Agents from Claude Code, routes the key around the conversation. It tells Claude to check first whether `ANTHROPIC_API_KEY` is already set in the shell. If it is, Claude skips the request and copies it into `.env` without printing it.

Otherwise Claude pre-creates `./my-agent/.env` with the Write tool, because a shell `> .env` redirect is typically permission-blocked. It runs `chmod 600`, adds the file to `.gitignore`, and asks her to paste the key in using the file's absolute path, since her terminal's working directory differs from Claude's.

The skill's only hard rule is that the key never lands in the chat or an exported transcript. If it does, she is told to rotate it.